A game-studio tools programmer holds a signed token for his company's meeting app and wonders how to present it to the library from C++. The Zoom plugin's Windows Meeting SDK skill, in Anthropic's knowledge-work-plugins repository, authenticates the Zoom Meeting SDK for Windows with a JWT as follows. It includes `<auth_service_interface.h>`, calls `CreateAuthService(&authService)` to get an `IAuthService*`, puts the token in `AuthContext.jwt_token`, and calls `SDKAuth`. The event listener must be registered with `SetEvent` before `SDKAuth` is called.

```cpp
#include <auth_service_interface.h>

IAuthService* authService = nullptr;

CreateAuthService(&authService);
if (!authService) return false;

authService->SetEvent(new AuthServiceEventListener(&OnAuthenticationComplete));

AuthContext authContext;
authContext.jwt_token = jwtToken.c_str();

SDKError err = authService->SDKAuth(authContext);
```

Here `jwtToken` is a `std::wstring`, and `AuthServiceEventListener` is the example's own listener class. The skill adds that the callback won't fire without a Windows message loop.